# Decision guide: cached or fresh, full or trimmed, in Claude web fetch

Two optional parameters on newer versions of Claude's web fetch tool deserve a deliberate choice. Neither works on Microsoft Foundry deployments hosted on Azure, which support only `web_fetch_20250910`.

**Does the content have to be current?** The tool caches results, and `use_cache` decides whether a cached copy may be served. Its default is `true`. Setting `"use_cache": false` skips the cache and retrieves fresh content, and it needs `web_fetch_20260309` or later, which includes `web_fetch_20260318`. Skipping the cache adds latency, so choose it in just two situations:

- The user has explicitly asked for fresh content.
- The source changes rapidly.

Otherwise, leave the default alone.

**Does your application need the raw page in the response?** When Claude fetches from inside a code execution call and that call completes in the same response, having consumed the result, `response_inclusion` determines how the fetch result blocks show up. It requires `web_fetch_20260318` or later and defaults to `"full"`.

- Keep `"full"` if you read the fetched page yourself.
- Pick `"excluded"` for agentic workflows that have no use for raw page content. The nested `server_tool_use` and result block pairs are then removed from the response altogether.

**Is the goal to spend fewer tokens?** Then `"excluded"` is the wrong lever. Claude reads what the code outputs, not those nested blocks, so token usage stays the same.

A tool that needs both fresh content and a trimmed response uses the latest version:

```json
{
  "type": "web_fetch_20260318",
  "name": "web_fetch",
  "use_cache": false,
  "response_inclusion": "excluded"
}
```